`TUNNEL_TOKEN` is the environment variable whose Secret reference shows which connect token Secret each pod of a Helm-installed Claude Enterprise MCP tunnel reads. Print those names after switching Secrets in response to a leak:

```bash
kubectl -n mcp-tunnel get pods -l app.kubernetes.io/instance=mcp-tunnel,app.kubernetes.io/component=gateway \
  -o jsonpath='{..env[?(@.name=="TUNNEL_TOKEN")].valueFrom.secretKeyRef.name}'
```

Continue only if the output holds the new name and no other. Then delete the old Secret that you recorded, and keep the `mcp-tunnel` Secret. An install with another name uses that name in place of `mcp-tunnel`.